`forceLoginMethod` and `forceLoginGatewayUrl` are keys an administrator can place in a machine's Claude Code managed settings. Setting `forceLoginMethod` to `"gateway"`, or setting `forceLoginGatewayUrl` at all, makes the Claude apps gateway sign-in a requirement for Claude Code sessions on that machine. One exception applies: a user who selects a cloud provider through a variable such as `CLAUDE_CODE_USE_BEDROCK` doesn't need the gateway sign-in for that session.